The `solo` skill belongs to the math-proof plugin in Anthropic's anthropics/claude-plugins-official GitHub repository. It instructs Claude to work on a single hard mathematics problem itself, inside the current Claude Code session, with no sub-agents and no rounds. Claude is told to reason in stages, to record each settled step in a notes file, and to finish by writing a self-contained `proof.md`.